The bucket selection for an Enterprise Frontier Safeguards (EFS) workspace is the Google Cloud Storage bucket you choose under **Sealed Safety Data storage** in the Claude Console. EFS is in beta. On Claude Models on Google Cloud (Anthropic managed), saving the selection doesn't guarantee that it applies at once. Before it takes effect, Sealed Safety Data might be written to Anthropic-managed storage rather than to your bucket. Limit the workspace to test requests without sensitive data for as long as that period lasts.